Eve Legal, also called Eve, is an AI-native platform for plaintiff-side law firms. The company is a North American startup in the legal industry, and it builds on Anthropic's Claude Platform. According to Anthropic's customer case study on the company, over 1,700 firms were running on Eve roughly two years after its launch. Of those firms, 500 had been added in the quarter of the case study alone.